**DataCamp plugin: team admin features**

The DataCamp plugin for Claude includes team admin features that unlock only after the user authenticates. Once authenticated, a user can manage groups, members, and assignments. The plugin's marketplace listing also offers live reporting on progress, engagement, and adoption, with the stated aim of tracking "how learning is landing across your organization." Authentication separates these features from catalog search and lookup, which need no sign-in.